**Q: I'm generating typed bindings for the Claude Messages API. What does `ToolsetToolUseBlock` expand to, and how large is the browser branch?**

`ToolsetToolUseBlock` is a union of three members: `BrowserToolUseBlock`, `ComputerToolUseBlock` and the generic `ToolUseBlock`. The first two are unions themselves, so your generator has to handle nesting.

The browser branch, `BrowserToolUseBlock`, has 31 variants. Among them are `BrowserNavigateToolUseBlock`, `BrowserListTabsToolUseBlock` and `BrowserNewTabToolUseBlock`. The computer branch, `ComputerToolUseBlock`, is smaller, with 17 variants such as `ComputerKeyToolUseBlock`. The third member, `ToolUseBlock`, is a single object and not a union. Its `name` is a string of at least one character, and its `input` is a map of unknown values.